**Handover note: taking custody of the certificates for our Claude Enterprise MCP tunnel**

You're inheriting two private keys, and neither leaves our organization. One belongs to the tunnel's certificate authority (CA), the other to the server certificate on our proxy, the component in our network that decrypts MCP requests from Anthropic.

**Why Anthropic trusts our proxy.** In the TLS session that encrypts traffic from Anthropic to the proxy, Anthropic verifies our server certificate against the CA certificates on the tunnel. Revoked and expired CA certificates don't count. A tunnel with no CA certificate gets no connection from Anthropic at all.

**What a lost key enables.** Either private key, combined with a connect token (the credential that authenticates the tunnel client's connection), lets an attacker stand up a proxy that Anthropic accepts as ours. That proxy can read our requests, OAuth tokens among them, and the TLS session does nothing to stop it.

**Two ways to the same result without your keys.** Someone holding a connect token plus a setup token can add a CA that they control. An Owner's account is the third sufficient set of credentials.

**What a connect token does alone.** Its holder can redirect requests to a tunnel client of their own, which can cause failures for our members, but the encryption keeps the contents closed to them.

**One thing to confirm in your first week.** The setup token should have been revoked once setup finished. Revocation exists for both Helm and Docker Compose installs, so check whichever one the tunnel runs on.